**Adding a document to every index in one call**

A hybrid search pipeline with a vector index and a BM25 index can load a document into both through a single call. The Building with the Claude API course on Claude Academy does this in Python with a loop over `self._indexes`, the list of wrapped indexes:

```python
for index in self._indexes:
    index.add_document(document)
```

The `document` argument is typed `Dict[str, Any]`. That loop is the whole body of `def add_document(self, document: Dict[str, Any])`, a method of the course's `Retriever` class.